Attaching an AWS KMS key to a workspace as a customer-managed encryption key (CMEK) on Claude Platform on AWS calls for permissions from two namespaces. On the workspace side, the IAM principal you sign in with holds `aws-external-anthropic:CreateWorkspace` or `aws-external-anthropic:UpdateWorkspace`. On the key, it holds `kms:Encrypt`, `kms:Decrypt`, and `kms:DescribeKey`. Selecting the key from a list is an optional convenience, and the permissions behind it are `kms:DescribeKey` and `kms:ListKeys`.